**Layout of `json-schemas/adm/` in the ASM repository**

The `json-schemas/adm/` directory of the official Allotrope Simple Model (ASM) repository holds the schemas for this JSON-based laboratory instrument data standard. As shown in the ASM schema overview of the instrument-data-to-allotrope skill in Anthropic's bio-research plugin, each path has three parts: a folder named for the technique, then `REC/<year>/<month>/`, then the file `<technique>.schema.json`.

```
json-schemas/adm/
├── cell-counting/
│   └── REC/2024/09/
│       └── cell-counting.schema.json
├── spectrophotometry/
│   └── REC/2024/06/
│       └── spectrophotometry.schema.json
├── plate-reader/
│   └── REC/2024/06/
│       └── plate-reader.schema.json
└── ...
```